**Q: I'm building an adoption dashboard for our Claude Enterprise rollout. Which top-line numbers does each day's summary give me?**

Each daily entry from the Claude API's Get Activity Summaries endpoint (`GET /v1/organizations/analytics/summaries`) includes these fields:

- Timestamps: `starting_at`, `ending_at`
- Seats and invites: `assigned_seat_count`, `pending_invite_count`
- Active users: `daily_active_user_count`, `weekly_active_user_count`, `monthly_active_user_count`
- Adoption: `daily_adoption_rate`, `weekly_adoption_rate`, `monthly_adoption_rate`

One exception matters for a dashboard. If you scope the series with `filter[]=rbac_group_id:{id}`, the org-wide seat and invite fields and the adoption rates derived from them are null. Recent values may also be revised by a few percent over the following days. Your API key needs the `read:analytics` scope.